A database engineer has just edited a migration file for a library booking system, and her teammate has reworked part of the login code. Both wonder whether changes like these have been followed by incidents recently.

They can find out with PagerDuty Pre-Commit Risk Score, a plugin made by PagerDuty that requires a PagerDuty API key. PagerDuty suggests running its `/risk-score` command after modifying database migration files or authentication code, which matches both edits.

The plugin first identifies structural risk signals in the diff, the set of code changes being assessed. It then cross-references those signals with past incident patterns. The result shows whether similar changes have preceded incidents in the last 90 days. Each engineer runs `/risk-score` after making the modification and reads the assessment before committing.